A chemistry tutoring app built on Claude shows many zeros in its eval, all averaged into one score. Some came from the model declining a question, some from runs that the test harness killed, and some from wrong answers. The developer cannot tell how much of the gap is about ability.

When hill-climbing, that is, iterating on an app against a fixed eval, these outcomes need separate accounting. A safety refusal is not a capability failure. A harness-killed attempt is neither a refusal nor a capability failure. Each attempt should record one failure class:

- refusal
- harness-or-serving error
- timeout
- genuine failure

Zeros caused by refusals are then reported separately from zeros caused by capability misses. With a class on every attempt, the tutoring developer can see how many questions were answered incorrectly, a count that the single averaged rate had hidden.